Four folders starting with `review-` show up in the role policies for a theater company's bucket, and the developer behind its Claude rehearsal planner wants to know which ones Anthropic can change.

They belong to customer-owned storage on Amazon S3, under Enterprise Frontier Safeguards (EFS, in beta). Anthropic reaches them through the `review` IAM role:

| Prefix | Contents | What `review` does |
| --- | --- | --- |
| `review-cases/` | Safety Cases | writes, reads, lists |
| `review-summaries/` | summaries | writes |
| `review-notices/` | Safety Notices | writes |
| `review-responses/` | the customer team's responses | reads, lists |

The role can permanently delete cases, summaries and Safety Notices. The theater team's responses are treated differently: `review` cannot write, change or delete any of them. It also cannot read a Transcript.